**A teammate began moving her personal Claude data into a previous employer's organization in mid-2026 and never finished. Could that hide her instructions from our Compliance API results?**

Yes. The user preferences endpoint (beta, Claude Enterprise only) withholds both `conversation_preferences` and `cowork_global_instructions` for a member who did any of these:

- Chose to start fresh in a domain claim, which asks people to either move their personal account's data into an organization or start fresh without it.
- Missed a domain claim's response deadline.
- Started moving personal account data into an organization before September 1, 2026 (UTC).

She fits the third case. The move counts with or without a domain claim and even when unfinished, and the claim or move can involve any organization, including one outside your parent organization.